An error handler written for a dental-scheduling product fixes outdated repository names automatically whenever it sees `repository_renamed`. The week the company's GitHub organization changed its name from `acme` to `acme-labs`, the handler never fired, and the sync simply failed.

The sync sends `acme/*` to Update Bundle Repositories in the Claude Tag API (beta; Claude Enterprise organizations only). An `owner/*` entry in a Bundle's write access list names every repository that the GitHub App reaches in that GitHub organization. After the organization is renamed, its former `owner/*` entry returns `repository_not_available`. The `repository_renamed` code belongs to renamed repositories and, possibly, transferred ones.

The handler needs a second branch. It can call Get Bundle Repositories, whose entries use GitHub's names at request time, and take `acme-labs/*` from there. One exception applies: if another connected GitHub organization took the old name, the API can accept `acme/*` and grant access to that organization.